A manufacturing company's tooling team keeps a private log inside its automation scripts, so that it can later tell which Claude changes in Slack came from a script. The log is incomplete, and a developer wants to get the same answer from the recorded events.

The actor on each Activity Feed event supplies it. In an event from the Claude Tag API, which is in beta and available to Claude Enterprise organizations only, the actor is an `api_actor`. It carries the ID, prefixed `apikey_`, of the Enterprise Admin API key behind the request.

To attribute a change, the developer checks whether the event's actor is an `api_actor` and compares its `apikey_` ID with the ID of the key that the script uses. This works for changes made while the Compliance API was on, since the feed records only then.